To take a Claude Agent SDK research agent from a notebook to a deployed service, Anthropic's claude-cookbooks repository shows three options: local Docker or docker-compose (Tier 1), Modal Sandbox (Tier 2), and pod-per-session on a Kubernetes cluster you run yourself (Tier 3). The agent being deployed comes from `00_The_one_liner_research_agent.ipynb`, and `07_Hosting_the_agent.ipynb` walks through the whole story. The deployment files sit in the `docker/`, `modal/` and `kubernetes/` folders under `claude_agent_sdk/hosting/`.